**Counting how many people used a skill over a month**

Adding up daily user counts would count a person once for every day they activated a skill. To get the number of different people across a period, a Claude Enterprise organization requests a date range from the Claude API with a `read:analytics` key:

```
GET /v1/organizations/analytics/skills?starting_date=2026-07-01&ending_date=2026-08-01
```

Get Skill Usage then counts distinct users exactly over the full window instead of summing the days, so someone who used the skill on ten days is counted once. The result arrives in the numeric field `distinct_user_count`, which for a single `date` covers just that day.